A small architecture practice has decided to start using Claude, and Tomás, the office manager, has been asked to sort out the purchase before a project kicks off on Monday. It is Friday afternoon, and he doubts he has time to send an inquiry and wait for a reply.

When he opens the Contact sales page on claude.com, he finds an option aimed at this problem. Under the heading "Skip the wait," the page reads: "Chat with our buying agent and get started in minutes." The buying agent is reached through a chat, which Tomás opens by selecting "Chat now" on that page.

Anthropic presents this chat as a way around the wait, and the promise of starting in minutes is the page's own claim. The address is https://claude.com/contact-sales.